A solo founder is building a wedding-speech drafting tool on the Claude API. It has no users yet, so there are no logs or complaints. She jots down eight requests from memory, including a feuding family and a best man who hates public speaking, and plans to judge every prompt change on those eight.

Hand-written examples are a recognized source in the `/claude-api build-eval` workflow, ranked third after production logs and bug reports. The workflow asks the developer for five to ten examples off the top of her head.

Such examples usually skew toward what is salient to the author and away from what is frequent. For that reason they serve as a seed for the eval set, the collection of inputs that the app is run against and graded on, and not as the whole set. A first eval aims for fifteen to a hundred inputs.